**Enrichley has four features, so all four have a "prepare" tool and a "run" tool, correct?**

Not quite. The Enrichley plugin for Claude lists matching prepare and run tools for three features. Company Lookalike has `enrichley_prepare_company_lookalike_run` and `enrichley_run_company_lookalike`. People Search has `enrichley_prepare_people_search_run` and `enrichley_run_people_search`. Email Finder has `enrichley_prepare_email_finder_run` and `enrichley_run_email_finder`. No such pair is listed for Email Validation, the fourth feature. Enrichley has users review the quantity and maximum credits and confirm before any paid search or enrichment run, while standalone single-email validation costs 1 credit per check without a separate quote or confirmation.